Proposals at a construction firm are Word files that Claude edits by changing the unpacked XML. Now and then a rebuilt file turns out broken, and nobody can tell which edit caused it.

For an Agent Skill that includes code, meaning `SKILL.md` instructions plus scripts, the answer is a feedback loop: run a validation script right after the edits and allow no progress until it passes.

```markdown
## Document editing process

1. Make your edits to `word/document.xml`
2. **Validate immediately**: `python ooxml/scripts/validate.py unpacked_dir/`
3. If validation fails:
   - Review the error message carefully
   - Fix the issues in the XML
   - Run validation again
4. **Only proceed when validation passes**
5. Rebuild: `python ooxml/scripts/pack.py unpacked_dir/ output.docx`
6. Test the output document
```

Because `validate.py` runs before `pack.py`, Claude catches XML errors early, while the directory is still unpacked. Testing `output.docx` remains the last step even after validation has passed.